**Q: `claude plugin marketplace list` shows a "From claude.ai:" block in my terminal, but it vanishes with `--json`. What is it, and why the difference?**

That block closes the text listing when your terminal sessions sync plugins from your claude.ai account, and it needs Claude Code v2.1.273 or later. It names marketplaces that claude.ai lists for your account and that you haven't added yet. Both git-based and hosted marketplaces can appear in it.

The `--json` output is limited to configured marketplaces, so the block is left out. To see the ones not yet added, run the command without the flag:

```bash
claude plugin marketplace list
```